"Connect everything now and disconnect the extras later" is the plan of a DevOps engineer at an energy-reporting startup that calls Claude on Amazon Bedrock from several AWS accounts. The startup's end customers (business clients) will apply directly to Anthropic for zero data retention (ZDR) on Covered Models.

Linked accounts are indeed required: on Amazon Bedrock the platform needs linked AWS accounts, and on Claude Models on Google Cloud (Google managed) it needs linked Google Cloud projects. The flaw is the cleanup step, because a platform can't unlink these accounts or projects itself. The engineer should link only the ones named in Anthropic's guidance on using user profiles on a cloud platform. Microsoft Foundry works differently: there the platform asks its account team to link its Foundry organization. In every case, the account team should be contacted before the Platform Zero Data Retention terms are accepted.